Peter Szalontay, Co-Founder & CEO of the Claude-powered web app platform Lazy AI, stated the company's view on learning in Anthropic's case study: "We believe that the best way to learn is through fun passion projects." He went on to say that what people regard as fun or as a personal project can often lead to innovation, and that many fun projects can turn into successful businesses.